Priya built a prototype travel-planning agent on the Claude API over a hackathon weekend. The prototype is retired now, and she wants to throw out everything it saved in one step instead of leaving it lying around.

What she wants to remove is a memory store, the object that holds memories and their memory versions. The Claude API deletes one through the beta endpoint Delete a Memory Store:

```
DELETE /v1/memory_stores/{memory_store_id}
```

One call covers the whole job, because deleting a store also deletes all its memories and all its memory versions. The same reach is the risk. The deletion can't be undone, so Priya should make sure that nothing in the store is still wanted and that the ID in the path belongs to the hackathon prototype before she sends the request.